# Code review: a shared set of input keys in an MCP client

This change adds support for the Model Context Protocol (MCP) Tasks Extension to a client that already handles Multi Round-Trip Requests (MRTR), where a server asks for input with an `InputRequiredResult`. The review follows SEP-2663, created 2026-04-27, which is Final and historical; the current MCP specification is authoritative. The snippet is Python-style pseudocode and uses no SDK.

```python
seen_keys = set()   # shared by the MRTR phase and the task phase

def answer_new(input_requests):
    for key in input_requests:
        if key not in seen_keys:
            seen_keys.add(key)
            answer(key)

def on_result(result):
    if expecting_task:
        start_polling(result["taskId"])
    else:
        answer_new(result["inputRequests"])
```

**Comment 1: remove `expecting_task`.** A client is unaware in advance that the server will create a task, so nothing can set this flag correctly. Each response is typed independently by its `resultType` discriminator. Branch on the value received, with `"input_required"` for an MRTR exchange and `"task"` for a task, and carry no state between the two modes.

**Comment 2: `seen_keys` must not span both phases.** The flows share field names but keep separate state. Once the server returns any `resultType` besides `"input_required"`, the MRTR phase has ended and its `inputRequests` keys are consumed. The task phase opens with `CreateTaskResult` and tracks its own keys.

**Comment 3: the shared set can drop a real request.** Uniqueness of a task's `inputRequests` keys holds for the lifetime of that task and does not reach back to the preceding MRTR phase. If a task uses a key that also appeared earlier, `answer_new` skips it and the request goes unanswered. No deduplication across the two flows is needed, so any key tracking should start fresh when the task begins.